**Q: I avoid `/update-config` in Claude Code because it eats something like 90K tokens of context. Any way around that?**

Update Claude Code. Your figure matches the earlier behavior, when `/update-config` consumed about 93,000 tokens of context. Version 2.1.326, released November 16, 2026, cut that to about 13,000 tokens for the command in the terminal. The same release note included a second improvement: when a settings edit is rejected, the rejection quotes only the settings that were changed. The token reduction was reported for the terminal specifically. To see whether your install already includes it, run this and look for 2.1.326 or later:

```bash
claude --version
```